The concept-map template in the Playground plugin's playground skill defines the prompt output as a targeted learning request shaped by the user's knowledge markings. Its model text reads:

> "I'm learning [CODEBASE/DOMAIN]. I already understand: [know nodes]. I'm fuzzy on: [fuzzy nodes]. I have no idea about: [unknown nodes]. Here are the relationships I want to understand: [edge list in natural language]. Please explain the fuzzy and unknown concepts, focusing on these relationships. Build on what I already know. Use concrete code references."